**Two new files on disk, one Helm install to update**

Once a replacement `tls.crt` and `tls.key` have passed their check, a Helm install of a Claude Enterprise MCP tunnel still has to receive them. Change into the directory where both files sit, generate the Secret's YAML with a client-side dry run, and pipe it into a patch:

```bash
kubectl -n mcp-tunnel create secret generic tunnel-tls \
  --from-file=tls.crt --from-file=tls.key --dry-run=client -o yaml |
  kubectl -n mcp-tunnel patch secret tunnel-tls --patch-file /dev/stdin
```

Swap `mcp-tunnel` for your install name if it differs. The object being patched is `tunnel-tls`, the Secret named by `serverCertSecret`.